**Attaching your own identifier to a recorded denial**

An Inference hooks denial (Claude Enterprise only) is recorded as an `inference_hooks_request_denied` compliance activity. The AI security server, meaning your HTTPS service that issued the verdict, can have its own identifier for that evaluation stored on the activity. To do so, it sets `reference_id` in the verdict body, for example `"reference_id": "scan_01HXPT4R9V"`. Null is accepted, and so is a string of up to 50 characters limited to `[A-Za-z0-9._:/-]`. End users never see the value. It should still be opaque, so neither personal data nor any content from the request belongs in it.